Three days into a new job, a junior developer has been asked to change the checkout flow and cannot tell where a request enters the system or what it touches. The `code-explorer` agent in Anthropic's Feature Development Plugin is built for this kind of question. It deeply analyzes existing codebase features by tracing execution paths. Its focus covers five areas: entry points and call chains, data flow and transformations, architecture layers and patterns, dependencies and integrations, and implementation details. The agent runs automatically in Phase 2 (Codebase Exploration) of the plugin's `/feature-dev` workflow, and he can also invoke it manually with a plain request, as in the README's example: "Launch code-explorer to trace how authentication works".